A purchasing analyst adds up the costs on a job and gets a figure that looks wrong. One supplier billed in one currency, another in a different one, and the sheet held only plain numbers. She wants to know how software passing data between steps can avoid this.

The Claude for Manufacturing plugin, in the GitHub repository anthropics/claude-plugins-official, addresses it in its handoff contracts, the files that define the shape one skill emits and another consumes. Rule 5 says every quantity carries its unit. A count travels with its unit of measure, and an amount of money travels with its currency code. The reasoning is stated directly: "A total computed across two units is not a total." For that reason a contract never holds a bare number in any place where the unit could vary.